**My lead wants one "before" number for our preserved-thinking work, and I want to know which code path to blame. What do I use for each?**

For the baseline, report the share of conversations that have a first break. A break happens when a Claude model with preserved thinking, such as Claude Fable 5.2, receives a replayed `thinking` block whose earlier conversation your app has edited.

For the code hunt, use the first-break turn. Log a client-side digest on every Claude API request covering the three bound parts: a hash of the canonical `system`, of the name-keyed `tools`, and of `messages` up to each replayed thinking block. The request where the digest changed is the request right after the edit, so inspect what your harness did just before it.